`POST https://api.zoom.us/v2/im/chat/messages` is the Zoom Chatbot API endpoint for sending a message as a bot. The Zoom plugin's Team Chat skill calls it with a bearer token and four body fields: `robot_jid`, the bot's JID (its identifier), read from the `ZOOM_BOT_JID` environment variable; `to_jid` and `account_id`, both taken from the webhook payload; and `content`, which holds the message.

```javascript
await fetch('https://api.zoom.us/v2/im/chat/messages', {
  method: 'POST',
  headers: {
    'Authorization': `Bearer ${accessToken}`,
    'Content-Type': 'application/json'
  },
  body: JSON.stringify({
    robot_jid: process.env.ZOOM_BOT_JID,
    to_jid: payload.toJid,           // From webhook
    account_id: payload.accountId,   // From webhook
    content: {
      head: { text: 'Build Notification' },
      body: [{ type: 'message', text: 'Deployment successful!' }]
    }
  })
});
```